**A co-editor tagged Claude on our artifact, but no answer showed up in the thread**

*My teammate is an editor on a Claude Code artifact I published. He mentioned `@claude` in a thread while my session was running. Claude never responded there. Shouldn't it?*

Not yet. A comment that another editor sends to Claude can reach a Claude Code session on your computer, and Claude can read that thread without any request from you. Answering is a separate matter: Claude can post in the thread only after you have sent your own comment to Claude in it.

Open the thread on the page and add a comment with **Send to Claude** selected, or mention `@claude`. Comment watching of this kind requires Claude Code v2.1.228 or later.